Mei, a data analyst, has a reporting routine that runs in stages, and she wants Claude to know both what to run at each stage and how to recognize that it worked. The `SKILL.md` template recommended in Anthropic's "The Complete Guide to Building Skills for Claude" handles this in its Instructions section, which is divided into numbered steps. `SKILL.md` is the main file of a skill, and the template's sample step reads:

````markdown
## Instructions

### Step 1: [First Major Step]
Clear explanation of what happens.

Example:
```bash
python scripts/fetch_data.py --project-id PROJECT_ID
```
Expected output: [describe what success looks like]
````

The step has three parts under its heading: a clear explanation of what happens, an example command in a bash code block, and an "Expected output" line that describes success. Mei replaces the bracketed text and adds more steps as needed.